**Page size and token rules for `user_preferences`**

`limit` on `GET /v1/compliance/organizations/{org_uuid}/user_preferences` defaults to 20 and cannot exceed 100. Its companion `page` takes the `next_page` token from the previous response, copied without any change. This Claude Compliance API endpoint, which is in beta and serves only Claude Enterprise organizations, adds a consistency rule for its two filters. The values of `include_unset` (list every current member) and `user_ids[]` (list specific members) must be identical on every page request. A request that breaks this rule returns 400 Bad Request.